# What a new session starts with: model, effort and mode in Claude Desktop

A new session in a third-party (3P) deployment of Claude Desktop begins with a model, an effort level and, in Code sessions, a mode such as Auto. Version v20.24353.0 (2027-01-05) affected all three, and it extended the pricing settings too.

**Model.** The release introduced `defaultModel`. When `inferenceModels` is not set, new chats, tasks and Code sessions open on the model it names. Users may notice the change, because the setting can override their own picks one time. It should enter a device profile only after every device has updated.

**Effort.** When the app cannot match a model name to a Claude model, as with a gateway alias, the default effort became Medium. That was often a step down from before. An administrator can start the default model at a different level with `defaultModelEffort`, or can add `behavesAs` to the `inferenceModels` entry so that users select a level.

**Mode.** Code sessions on Claude Opus 4.6 and Sonnet 4.6 began to open in Auto mode, as they already did on newer models. A mode chosen by the user or by a setting takes precedence. Setting `autoModeEnabled` to `false` disables Auto mode across all models.

**Pricing.** The setting `inferenceModelPricing` gained rates for 1-hour cache writes and for long prompts. The ceiling for `inferenceModelPricingMultiplier` rose to 10, and `usageTags`, which is in beta, could hold up to 64 tags. Older versions can block WSL sessions when the multiplier exceeds 1 or the tags number more than 16, so all devices must be updated before those values are set.